**How to build a closing checklist from a purchase agreement with the corporate-legal plugin**

These steps follow Mode 1 of the closing-checklist skill, part of the corporate-legal plugin in Anthropic's claude-for-legal repository.

1. **Start from the signed or near-final purchase agreement.** The skill has Claude extract every condition precedent, every closing deliverable and every covenant with a pre-closing deadline. Conditions precedent appear in different places in different agreements, so Claude is told to read the actual section headings.

2. **Record each item with its citation.** Items go into `~/.claude/plugins/config/claude-for-legal/corporate-legal/deals/[code]/closing-checklist.yaml`, beneath the deal fields `deal_code`, `target_close`, `signing_date` and `last_updated`. The template's first entry reads:

```yaml
conditions_precedent:
  - id: CP-001
    item: "HSR waiting period expiration"
    category: "Regulatory"
    responsible: "Buyer counsel"
    due: 2026-04-15
    status: "Filed 2026-03-01, waiting period runs"
    blocking: true
    source: "Purchase Agreement §7.1(a)"
```

Deliverables use the same fields under `closing_deliverables`, with IDs such as CD-001.

3. **Research regulatory items before filling them in.** The skill notes that antitrust, foreign-investment and sector approvals (HSR-style filings, CFIUS, industry regulators) have jurisdiction-specific mechanics, thresholds and timing windows that change. Claude must find the currently operative rules on who files, when, what triggers a second request and how long the waiting period runs, cite primary sources and verify currency. Timing assumptions may not come from memory.

4. **Treat material-adverse-effect or material-adverse-change (MAE/MAC) conditions as negotiated text.** Claude pulls the defined term from the agreement and researches how the governing law reads that wording before flagging any event as a potential MAC trigger. The skill says Delaware, New York and other jurisdictions handle carve-outs and quantitative tests differently.

5. **Check consents one contract at a time.** Per the skill, the answer turns on governing-law default rules and each contract's anti-assignment language, so no default is assumed.